# Four Ways `ant apply` Declines to Change Anything

`ant apply` (`ant` CLI version 1.30.0 or later) creates and updates Claude API resources, such as agents, skills and deployments, from files in a repository. It records their IDs in a lockfile, `claude-lock.json`. A run can end with no changes for several unrelated reasons, and each has its own remedy.

**No terminal.** The command normally prints a plan and waits for approval. On a CI runner it prints the plan and stops:

```text
cannot ask for confirmation without a terminal; re-run with --yes to apply, or --dry-run to see the plan only
```

Run `ant apply --yes .` instead. Keep the directory argument, since `ant apply --yes` alone reconciles only the files that the lockfile tracks and passes over a newly added one.

**Wrong organization or workspace.** The lockfile names the organization and workspace that its resources live in, and credentials that resolve anywhere else are refused. Either switch credentials or select the matching lockfile with `--lock-file <path>`, which replaces the default upward search from the current directory. Keep one lockfile per organization or workspace.

**Outside changes.** When someone has edited, archived or deleted a resource elsewhere, for example in the Claude Console, the plan ends with `This plan cannot be applied:` and the command exits with `refusing to apply`. The `--force` flag applies anyway, overwriting the edit or creating a replacement. Confirm first that nobody made other changes, because those are overwritten too.

**A dry run.** With `--dry-run`, doing nothing is the intent: the plan is printed, no resource changes and the lockfile isn't written. The exit code is 0 even when the plan is blocked, so read the printed plan to learn whether it can be applied.